Kostiantyn Vlasenko, before he built the stress management app Respiro, used Claude to automate work tasks such as Jira updates and posting meeting notes in Slack. He had only recently started with the Claude Code CLI. Once he began building, he found that his project management background mattered more than coding skills. "I have a lot of experience managing real people," he said. "I realized this was the same thing, only managing agents inside my IDE."